**Q: For a claude-for-manufacturing nonconformance report, is "hole too big" a good enough description of the defect?**

No. The NCR contract of the claude-for-manufacturing plugin, which defines the nonconformance report that the `ncr-writeup` skill emits, uses that exact phrase as its example of what to avoid. It asks for the observed condition, measured where possible, and gives "Hole diameter 0.512 in" as the wording to use in place of "hole too big." The qualifier "where possible" matters: a measurement is expected whenever the condition can be measured. What was found is the first of four questions the report must answer, and it is recorded in the required `condition_found` field, with measured values in the `measurements` list.